`learn` is a component of Verity by Codacy, a plugin for coding agents in the Claude marketplace. It views and manages the durable project knowledge that Verity has accumulated. That knowledge is extracted from past analysis runs and consists of four kinds of item: decisions, patterns, gotchas and conventions.